A code reviewer is checking a pull request that adds encryption controls to a Windows app for Zoom meetings. The author copied one function name from a reference guide, and the reviewer remembers seeing a slightly different name in the same guide.

Both of them read it correctly. The Zoom plugin's Windows Meeting SDK architecture guide, in Anthropic's knowledge-work-plugins repository, names the encryption getter in two ways. Its code example obtains the controller, the object that operates the feature, like this:

```cpp
IMeetingEncryptionController* encryptionCtrl = meetingService->GetInMeetingEncryptionController();
```

Its controller list instead gives `GetMeetingEncryptionController()`, described as E2E encryption. The difference is the "In" after "Get". The guide does not say which spelling is right. It does tell developers to implement features by reading the SDK's `.h` header files, so the reviewer asks the author to confirm the name there.